Each time a new Claude model comes out, a platform engineer at an online retailer loses days reading upgrade documentation line by line and hunting for small changes. He asks a peer whether any company has found a quicker way to get from announcement to working code.

Resolve AI has described one. The company said that the Claude API skill, which gives Claude knowledge for writing Claude API code, helps its engineers adopt new model capabilities faster. In its words: "Instead of manually parsing migration guides and chasing every small API change, our team can move from model release to implementation in a single guided pass." This is Resolve AI's report about its own team. Resolve AI is also one of the companies that bundle the claude-api skill.